**Design note: what a marketplace adds on top of the MCP Registry**

**Context.** This note is for a team building a downstream aggregator, meaning a service such as an MCP server marketplace that pulls metadata from the MCP Registry through its API. The MCP Registry is the official metadata repository for publicly accessible Model Context Protocol (MCP) servers. It is in preview, and breaking changes or data resets may occur before general availability.

**Assumption to avoid.** An entry in the registry should not be read as proof that the registry scanned the server. The MCP Registry hands security scanning to two other parties. One is the set of underlying package registries that host the code. The other is downstream aggregators, which includes the marketplace being designed here.

**Room for the aggregator's own work.** The registry's metadata is deliberately unopinionated. Aggregators and marketplaces can implement additional security checks, ratings or curation. These are options open to each aggregator, so the team decides which to build: its own checks on listed servers, community ratings stored as additional metadata, a curated selection, or a mix of these.

**Features not to depend on.** Three spam prevention measures are under consideration for the registry's future: stricter rate limiting, AI-based spam detection and community reporting capabilities. None of them is among the registry's current mechanisms, so the marketplace design should not count on AI-based filtering or on community reports arriving from the registry.

**Sync schedule.** Aggregators are expected to pull new metadata on a regular but infrequent basis, for example once per hour.